`anthropic.claude-sonnet-5` and `global.anthropic.claude-sonnet-5` are the only prefixed model IDs for Claude Sonnet 5. The first is used on Amazon Bedrock, and the second on Amazon Bedrock (bedrock-runtime). The remaining platforms take the plain ID `claude-sonnet-5`. Those are the Claude API, Claude Platform on AWS, Microsoft Foundry, and both the Google managed and Anthropic managed versions of Claude Models on Google Cloud.